`mail.host` takes one of two kinds of value on a self-hosted Claude Managed Agents server: the SMTP server's hostname or its IP address. A port is never part of the value, since ports belong in `mail.port`. Whichever kind you choose, the certificate presented by the SMTP server has to match it. The setting is required, has no default and corresponds to the environment variable `CMA_MAIL__HOST`.

```yaml
mail:
  host: smtp.example.com
```

This excerpt shows only the host, and `mail.from` and `mail.recipients` must accompany it.